**`CLAUDE_CODE_AUTO_MODE_SERVER`**

`CLAUDE_CODE_AUTO_MODE_SERVER` controls whether Claude Code's auto mode uses the server-side classifier. Claude Code 2.1.281 (September 23, 2026) changed it to also apply on a direct Anthropic API connection. A value of `1` opts in to the server-side classifier. A value of `0` opts out, and the local classifier then counts toward usage.

```bash
CLAUDE_CODE_AUTO_MODE_SERVER=0
```